Rising scores with no real gain to ship is the outcome of optimizing against a faulty test suite. A single run of a broken eval already misleads, and repeated rounds of tuning a Claude API application on its scores compound the error, since the tuning chases an artifact of the eval itself. This failure is hillclimbing over a broken eval, and auditing the eval first is the way to avoid it.